**Our service account is already a member of a workspace as `workspace_user`, and I want it to be `workspace_developer`. Will adding it again fail as a duplicate?**

It won't, provided the workspace and the service account are not archived. When a service account is already an explicit member of the workspace, the Claude API's Add Workspace To Service Account endpoint (`POST /v1/organizations/service_accounts/{service_account_id}/workspaces`) replaces its `workspace_role` with the value you send:

```json
{
  "workspace_id": "workspace_id",
  "workspace_role": "workspace_developer"
}
```

Keep in mind that the replacement works in any direction: repeating the call with a different role overwrites whatever role the account held there before. The request needs an OAuth access token with the `org:admin` scope, not an Admin API key.